Every question Kenji gets about delivery times at his logistics firm costs him the same loop: ask Claude for a query, copy it into the company's warehouse, copy the rows back, spot a problem, repeat. He wants the shuttling to stop.

The README of Anthropic's Data Analyst plugin (in anthropics/knowledge-work-plugins) recommends connecting a data warehouse MCP server for the best experience. An MCP server is what gives the plugin direct access to the data. The examples given are Snowflake, Databricks, BigQuery or any SQL-compatible database. Once the connection is in place, Claude can query the warehouse directly, explore schemas and table metadata, run analyses end-to-end without copy-pasting, and iterate on queries based on the results. Kenji's manual loop then becomes something Claude carries out against the warehouse itself.